An application that wants to know what state a session is in, or how far the agent has come, learns it from the events it receives. In the Claude Managed Agents beta, these incoming events fall into three groups, named session events, span events and agent events. They flow from the session to you, the opposite direction from the `user.*` and `system.message` events that you send.